**I tried the Console link for my Managed Agents session with `default` in the URL and got "Session not found". Doesn't `default` always work?**

It works only when your API key belongs to the org's Default workspace. The live view, which lets you watch a session without parsing the event stream, is at `https://platform.claude.com/workspaces/{workspace}/agents/sessions/{session.id}`. For any other workspace, `{workspace}` must be that workspace's ID. The session response doesn't carry it, so copy it from the Console URL bar or keep it as a config value. In TypeScript, with `workspaceId` read from your config:

```ts
console.log(`https://platform.claude.com/workspaces/${workspaceId}/agents/sessions/${session.id}`);
```

Printing this right after creating the session gives you a clickable link during local development. On the "Session not found" page, the **Search workspaces** button locates the session, but there is no automatic redirect.